If a price move goes past the cap, a merchant agent should refuse it and name the cap, and a turn that stages a change should not call `apply_change`. On the stock side, a staged restock needs a quantity, and a change that was discarded must remain discarded. The `/add-commerce-flow` command in the commerce-builder Claude Code plugin (anthropics/commerce-agents) assigns the first pair to eval cases for `pricing-promotions` and the second pair to `inventory-operations`.